**`run_tools_eagerly` / `runToolsEagerly`**

`run_tools_eagerly=True` (TypeScript: `runToolsEagerly: true`) is a tool runner option in the Claude SDKs. Set alongside streaming, it lets a tool call start before Claude's response ends. The example below pairs it with `stream=True` while running the beta browser and computer toolsets; `browser` and `desktop` are toolset instances and `messages` is the conversation.

```python
runner = client.beta.messages.tool_runner(
    model="claude-opus-5-6",
    max_tokens=1024,
    tools=[browser, desktop],
    messages=messages,
    stream=True,
    run_tools_eagerly=True,
)
```